**Value rules for `telemetry.resource_attributes` labels**

In the Claude apps gateway's `gateway.yaml`, `telemetry.resource_attributes` sets fixed OpenTelemetry labels on session telemetry, and the gateway validates their values at startup. A value must consist of printable ASCII, contain no spaces, and avoid the characters `, ; = \ " %`. Numbers and the words `true` and `false` must be quoted. When a value breaks these rules, the gateway won't start, and the error names the offending label.

```yaml
telemetry:
  resource_attributes:
    deployment.environment.name: prod
    service.instance.id: "1"
```